Retrying without the token is the way forward when a fallback model won't accept a setting from a refused Claude request, unless the setting is effort or speed. One kind of fallback credit token (beta) offers more. With it, a rejected `output_config.task_budget`, `output_config.effort` or `thinking` field can be taken out of the retry, removed outright and not given a substitute value. That kind comes from a request sent with `server-side-fallback-2026-07-01`.